**Decisions to settle while building against a test customer: Linked billing on the Claude API**

A team that adds Linked billing, in which a customer's Claude organization pays for the requests that an app bills to it, makes its first link and its first billed requests with a test customer. The feature is in beta as part of Claude Platform OAuth. Endpoints and parameters can change, and it might not suit production use. The test-customer stage is a practical time to answer four questions.

| Question | What the platform does | What to decide |
| --- | --- | --- |
| Which requests carry the beta header? | Only requests that send `billing_policy` need `user-profiles-billing-2026-10-01`. | Which code paths add the header. |
| How does the app learn of an unlink? | Anthropic sends the developer no webhook event and no email when a customer unlinks. | How often to check that customers are still linked. |
| What follows an ended connection? | If the app still exists and no new connection replaces the old one, billed requests are typically refused within about 10 seconds with `user_profile_billing_not_authorized`. A request with the ended connection's access token can get a `401 authentication_error` instead. | How both errors are handled and shown. |
| What does a spending refusal mean? | `linked_organization_spend_limit_reached` can come from the app's monthly spend cap, the organization's **Monthly spend limit**, or a lack of credit that can pay. The error doesn't say which. | Wording that asks the customer to check all three. |

The last row needs care because the app can't see a customer's cap or how much of it has been used. Refusals caused by the cap last until 00:00 UTC on the first day of the next month, or until the customer raises or removes the cap.